Kwame runs engineering for a public-speaking coaching app. He wants smooth footage of whoever is talking in a Zoom session and had planned to ask for 25 still images per second. According to the manual WebSocket example in the Zoom plugin's RTMS skill (anthropics/knowledge-work-plugins), that rate is too high for still-image formats.

Zoom RTMS video parameters work as follows. `content_type` 3 means RAW_VIDEO. `codec` is 5 for JPG, 6 for PNG or 7 for H.264. `resolution` is 1 (SD), 2 (HD), 3 (FHD) or 4 (QHD). `fps` ranges from 1 to 30, but JPG and PNG have a maximum of 5. `data_opt` 3 selects a single active speaker. To reach 25 frames per second, Kwame uses H.264, matching the example's values:

```javascript
{
  content_type: 3,
  codec: 7,
  resolution: 2,
  fps: 25,
  data_opt: 3
}
```